**Paths that resolve differently across operating systems**

A path in a Claude Code plugin can open one file on one operating system and a different file on another. The validator flags this situation, and the fix is to rename the file or adjust the path in the way its output describes. In the output of `claude plugin validate`, look for the wording `differ only by letter case or Unicode form` or `Windows can open this path as another file`.